When one person asks @Claude for something in a Slack channel, everyone there sees the resulting work and anyone can build on it. Claude also brings up what matters to the channel as a whole, beyond the individual requester. Anthropic sums this up as "A shared resource in your channel," one of the features of Claude Tag.